**`match.claims`**

`match.claims` is a map of strings on an Anthropic federation rule, the authorization rule that binds an external OIDC identity to Anthropic. It contains exact-match `{claim: value}` pairs that are checked against the top-level claims of the JWT. Only string-valued claims can be matched this way. For non-string claims, the rule uses `match.condition` instead. The `anthropic_federation_rule` Terraform data source returns the map as read-only.